How long was each answer? That is what the operator of a Ruby gardening-advice kiosk wants logged after every question. Visitors already see Claude's reply appear live, and the developer has been estimating output size by counting the words that went by.

No estimate is needed with the Anthropic Ruby SDK. A stream from `client.messages.stream` offers `accumulated_message`, which waits for the end of the stream and returns the assembled message. That message carries the final usage reported by the Claude API, including the output token count:

```ruby
stream = client.messages.stream(
  model: :"claude-opus-5-6",
  max_tokens: 64000,
  messages: [{ role: "user", content: "When should I prune lavender?" }]
)

stream.text.each { |text| print(text) }

message = stream.accumulated_message
puts message.usage.output_tokens
```

The live printing has to stay above the `accumulated_message` call, because `stream.text` yields nothing once the stream is consumed.